A podcast search tool joins the transcripts of a show's whole back catalogue into one message and sends it to the Claude API. The call fails with status 400, type `invalid_request_error`, and the text "prompt is too long". The developer tries a smaller `max_tokens` value and sees the same failure. This error means that the input by itself is larger than the model's context window, so shrinking the output allowance does not address it. Every model returns it in that case. Claude 4.5 models and newer do accept requests where input plus `max_tokens` exceeds the window, but only when the input alone fits. The remedy is an input that fits the model's window, which is up to 1M tokens depending on the model. The token counting API can estimate the size of a batch of transcripts before it is sent.